**Status checks have a price in request quota**

Asking "is it done yet?" by repeatedly fetching a Claude Managed Agents session (beta), its threads or their events uses up an organization-level allowance. A workflow run, which executes a program the agent wrote, has a default lifetime of 24 hours, so a polling loop can add up to many requests. Following the run on the event stream of its session avoids the loop. The allowance being spent is the read limit for Managed Agents endpoints.